**`/terminal-setup` and iTerm2 clipboard access**

`/terminal-setup` is a Claude Code slash command that took on an extra job in version 2.1.121 (April 28, 2026). It began enabling the iTerm2 setting "Applications in terminal may access clipboard". The purpose was to make the `/copy` command work in iTerm2, including when Claude Code is running inside tmux.

```
/terminal-setup
```